# Questions about what `ant apply` does and does not do in Daily brief

**What does `ant apply` manage?**
Daily brief, a quickstart in anthropics/claude-quickstarts, runs as a scheduled deployment on Claude Managed Agents and needs no server kept alive. Six files describe its agent, sandbox, schedule, memory, spending cap and credential vault, and the `ant` CLI command `ant apply` applies them.

**How is it invoked?**
The user fills in `.env` with the Slack and GitHub tokens and runs the setup script:

```bash
cp .env.example .env
agents/setup.sh
```

One `ant apply` then creates the agent, environment, memory stores, vault and deployment.

**Do the tokens go through it?**
No secret ever passes through `ant apply`. After it has run, `agents/setup.sh` adds the two credentials to the vault, attaches the vault to the deployment, and pauses the schedule.

**How does the agent use those credentials?**
For Slack, which it calls with `curl` from the sandbox shell, the agent sees a placeholder in `$SLACK_BOT_TOKEN`. The real bot token replaces it at egress, on requests to `slack.com` only. For GitHub, the agent goes through GitHub's MCP server with the read-only token held in the same vault.

**Does `ant apply` write the preferences?**
It creates the `preferences` store, which is read-only to the agent, but not the `/preferences.md` file that the agent reads as every run begins. The user copies `preferences.example.md` to `preferences.md`, describes who they are, their channel IDs, repositories, destination channel and length cap, and runs `scripts/seed-preferences.sh preferences.md`. To change anything later, the user edits the file and seeds it again, and the next run picks it up.